**Q: My understanding is that `/vendor-review` in Anthropic's Operations plugin commits to a verdict and has a middle option between yes and no. Have I got that right?**

You have. The final recommendation of the `/vendor-review` skill, from the Operations plugin in the anthropics/knowledge-work-plugins repository, is one of three choices: Proceed, Negotiate or Pass. The choice is given with reasoning, and it is followed by leverage points for negotiation. The closing part of the skill's output template shows both pieces:

```markdown
### Recommendation
[Proceed / Negotiate / Pass] — [Reasoning]

### Negotiation Points
- [Leverage point 1]
- [Leverage point 2]
```

Negotiation Points is the last section of the template, directly after the Recommendation section.